`has_more` and `next_offset` are two of six fields in the paginated list response shown in the mcp-builder skill's Node/TypeScript MCP server guide; the others are `total`, `count`, `offset` and `items`. `has_more` is true when `total` exceeds `offset + items.length`. In that case `next_offset` equals `offset + items.length`, and otherwise it is `undefined`. The guide, in anthropics/skills, is for projects already on v1 of `@modelcontextprotocol/sdk`.

```typescript
const response = {
  total: data.total,
  count: data.items.length,
  offset: params.offset,
  items: data.items,
  has_more: data.total > params.offset + data.items.length,
  next_offset: data.total > params.offset + data.items.length
    ? params.offset + data.items.length
    : undefined
};
```